**Q: I sent Claude Cowork my audit-prep request and it came back with questions before doing anything. Did I write a bad prompt? Can I just ignore them?**

Questions at that point are expected, and they are worth answering. After your initial prompt in a Claude Cowork audit-prep task in the Claude desktop app, Claude may ask about your audit scope and requirements. It may then list its steps and mark each one done as it works, so you can see how far along it is. Your answers help Claude work more independently and produce results that are closer to finished. If it asks about the audit period or what the scope covers, give it those details.